**Q: A coworker told me every Claude Desktop extension has to ship with a logo. Is that right? And if I add one, where does it go?**

Your coworker is mistaken about the requirement. For an MCP Bundle (`.mcpb`), the zip package that installs a local MCP server into Claude Desktop, an icon is optional, though it is recommended.

Adding one takes two steps. First, put a file named `icon.png` in the root of the bundle. Second, reference that file in the bundle's `manifest.json`, the required metadata file. If you would rather use another name or location, a custom path works too, as long as you specify that path in the manifest.